Changing the model inside a non-interactive Claude Code run affects that one session and does not carry into later ones. Non-interactive mode is what the `-p` flag starts. The command that makes the switch is the same `/model` used in interactive sessions, but using it under `-p` has a version requirement: Claude Code has to be v2.1.205 or later.